Claude Founder House San Francisco is an Anthropic event that the Claude Startups page listed for October 6–8, 2026, during SF Tech Week. Anthropic described it as "built for the next generation of great AI companies." The listing invited founders to cowork with the Anthropic team, attend a number of talks and workshops, and close out the week with the Founder Salon.